A release script that loops over every plugin in a Claude Enterprise organization and uploads a new build will hit two kinds of refusal from the Plugins API. Plugins that individual members own answer with `403`. Plugins synchronized from Git answer with `400`, because their changes have to be made in the repository. The script should therefore send `POST /v1/organizations/plugins/{plugin_id}/versions` only for plugins that are organization-owned and belong to a `manual` marketplace.